**One Claude Tag value never flows down from the workspace**

Five Claude Tag settings can draw on a workspace or on the organization's Slack defaults. The sixth, which controls how Claude takes part in a channel, uses only what that channel stores, so an unconfigured channel has `null` for it. Code that resets settings by writing `null` should treat it separately, since it has its own rules for that. The exception is `reply_mode` (**How Claude participates** in claude.ai), an object-valued setting in the Enterprise-only, beta Claude Tag API.